**Taking one repository out of an organization policy**

When a single repository should no longer fall under your Claude Approvals organization policy, the edit is made in the config repository that holds the policy. Each organization rule there needs the exclusion in its `paths` list. The entry to add, with `<repository>` standing for the repository to leave out, is:

```yaml
- "!org:<repository>/**"
```

You need this exclusion both when turning Approvals off for that repository by deleting policy files and when moving its check to observe mode.